# Decision guide: who fixes an MCP OAuth error in Claude Code?

Four errors that stop Claude Code's OAuth sign-in to a remote MCP server call for action from different people. Match the opening words of the message to decide where to go.

| Message contains | Where the fix lies |
| :- | :- |
| `This server's URL is missing or not a valid URL` | The server's entry in your MCP configuration |
| `Issuer mismatch in authorization response` | The authorization server |
| `Stopped an OAuth request` | The first address named in the message |
| `Refusing to send credentials to non-https token endpoint` | How the token endpoint is served |

**Invalid URL: edit the configuration.** Give the entry's `url` the server's real endpoint, or define the environment variable named by its `${VAR}` reference. Run the sign-in again afterward.

**Issuer mismatch: retry, then report.** Attempt the sign-in once more from `/mcp`. If the same error returns, tell the server operator. The authorization server must send back, in the redirect's `iss` parameter, the same issuer that its metadata advertises.

**Stopped request: contact the owner of the redirecting address.** An OAuth endpoint redirected the request. The message comes in two forms, and in each the first address is the one that issued the redirect. Whoever runs it, such as the MCP server's operator, needs to remove or correct the redirect. Once that is done, try again from `/mcp`.

**Non-https token endpoint: add TLS.** This refusal comes from the v2 MCP runtime. The preferred remedy is an HTTPS token endpoint. A reverse proxy or tunnel that terminates TLS in front of the MCP server does the job, provided the server is also configured to advertise the `https://` address.